Could another account's S3 reports be dropped into our bucket? A developer at a garden-design app raises the question after noticing that an AWS service has write access to the bucket that stores data for its Claude features. In a customer-held bucket for Claude Platform's Enterprise Frontier Safeguards (EFS), the statement `S3DeliversInventoryReports` allows `s3.amazonaws.com` to call `s3:PutObject` only under `inventory/` and `safeguards-data/inventory/`, and only on these conditions:

```yaml
Condition:
  StringEquals:
    aws:SourceAccount:
      Ref: AWS::AccountId
    s3:x-amz-acl: bucket-owner-full-control
  ArnLike:
    aws:SourceArn: {"Fn::Sub": "${RetentionBucket.Arn}"}
```

The source account must be the bucket's account, the source ARN must be this very bucket, and the ACL must be `bucket-owner-full-control`, so reports about a different bucket are not covered. The reports are daily inventories in Parquet format. Anthropic's maintenance role reads them with `s3:GetObject` through `ReadInventoryReports` and may list both prefixes with `s3:ListBucket`.